# Timeline of a bug fix, from clone to pull request (Claude Managed Agents, Python)

Following one task in order shows which credential acts at each moment.

**Before the session.** The agent is defined on `claude-opus-5-6`. It names the GitHub MCP server, which supplies GitHub tools, and carries no credentials for it.

```python
import os

agent = client.beta.agents.create(
    name="GitHub Agent",
    model="claude-opus-5-6",
    mcp_servers=[{
        "type": "url",
        "name": "github",
        "url": "https://api.githubcopilot.com/mcp/",
    }],
    tools=[
        {
            "type": "agent_toolset_20260401",
            "default_config": {"enabled": True, "permission_policy": {"type": "auto"}},
            "configs": [
                {"name": "web_fetch", "enabled": False},
                {"name": "web_search", "enabled": False},
            ],
        },
        {"type": "mcp_toolset", "mcp_server_name": "github"},
    ],
)
```

**Session creation.** Both credentials enter here. The vault named in `vault_ids` holds the GitHub MCP OAuth credential, and the resource carries a separate token for git.

```python
session = client.beta.sessions.create(
    agent=agent.id,
    environment_id=env_id,
    vault_ids=[vault_id],
    resources=[{
        "type": "github_repository",
        "url": "https://github.com/owner/repo",
        "authorization_token": os.environ["GITHUB_TOKEN"],
        "checkout": {"type": "branch", "name": "main"},
    }],
)
```

**Initialization.** The repository is cloned into the container before the agent begins execution.

**Editing.** The agent changes files in the mounted repository and commits them with `git` through `bash`.

**Pushing.** `git push` leaves the sandbox without the token. An Anthropic-side git proxy adds `authorization_token` to the request after it has left the sandbox, and it does the same for `git pull` and for GitHub REST calls against the attached repository. The token is never inside the container, so no code there, including scripts that the agent writes, can read or exfiltrate it.

**Opening the pull request.** The agent calls the MCP tool `create_pull_request`, and the vault's credential authenticates this last step.